**Q: We're moving our Claude workload to a Microsoft Foundry resource in a fresh Azure subscription. The old subscription has Legacy ZDR, and our Claude Console org has ZDR too. Will the new one inherit it from either?**

It inherits from neither. Zero data retention (ZDR) doesn't carry over from another Azure subscription, and it doesn't carry over from a Claude Console organization. On Microsoft Foundry, legacy zero data retention (Legacy ZDR) stays off for the new subscription until Anthropic enables it for that subscription itself.

Request it through your Anthropic account team or your Microsoft seller. It is available to eligible customers under both Hosted on Azure and Hosted on Anthropic, subject to Anthropic's approval. Either contact can also answer questions about the new subscription's retention settings.